After reorganizing her repositories, a DevOps engineer syncs her company's organization plugin marketplace in Claude (a Team and Enterprise feature). It fails with "External plugin source type is not supported. Supported types: git-subdir, github, url." Some entries in `marketplace.json` point to private sources outside the connected repository that sync can't fetch.

The first fix keeps everything in Git. She moves the plugin folders into the marketplace repository and changes each entry's source to a relative path such as `"./plugins/my-plugin"`. Then she pushes and re-syncs. The same repair applies when plugins with unsupported private sources are skipped instead of failing the sync.

The second fix avoids restructuring the repository. In Organization settings > Plugins & skills, she clicks "Add," then "Upload a plugin," selects "Add to an existing marketplace," and uploads each affected plugin individually.